Nadia maintains her startup's code repository and has set up the Claude Code GitHub Action to review pull requests. The company has a Team plan with a pooled monthly balance in the Claude Console, and she figures that adding the `-p` flag will make those automated reviews count against it.

The flag doesn't change the outcome. Runs started by the Claude Code GitHub Action, an IDE extension, or the Claude desktop app count as Claude Code usage, so the monthly API credits for Max, Ultra, and Team plans don't cover them, even with `-p`. The credits cover `claude -p` and the Claude Agent SDK when you run them yourself with an API key from your linked Claude Console organization, since that is billed as Agent SDK usage. Nadia should leave the Action's runs out of her plans for the credit.